Plain `client.Beta.Sessions.Events.StreamStreaming` in the C# SDK is lazy: calling it makes no connection, and the connection starts only once your code begins reading. For Claude Managed Agents (beta) that makes it the wrong way to open a session stream ahead of sending a message, because a stream delivers only events that come after it opens. The same method reached through `WithRawResponse` is the one to await before the send.

```csharp
using var stream = await client.Beta.Sessions.Events.WithRawResponse.StreamStreaming(session.ID);
```